**Things you set up once and reuse in Claude Managed Agents**

Several parts of Claude Managed Agents are useful beyond a single session. Consider a travel-booking assistant that serves many travelers over many months.

Its definition lives in an *agent configuration*, which fixes the model, the system prompt, the tools, the MCP servers and the skills that a session runs. The configuration is reusable and versioned. A developer who prefers a visual interface can create, configure and test the agent in the agent builder in the Claude Console.

Each traveler's login for a third-party booking service belongs in a *vault*. Vaults hold per-user credentials, which you register one time and then reference by ID whenever you create a session. A different mechanism suits the case in which the agent calls an OAuth-protected MCP server under its own identity. There, a *workload authorization grant* applies: it is signed and short-lived, and you have no secret to store.

What the assistant learns, such as a traveler's preference for aisle seats, goes into a *memory store*. This is a collection of text documents that the agent can both read and write, so that information recorded in one session is available in a later one. Memory stores work in self-hosted sandboxes as well (sandboxes on your own infrastructure), where your worker downloads the store into the sandbox and syncs it back.

After months of bookings, the notes may need reorganizing. The *Dreams* job reads the memory store together with transcripts of past sessions, and it writes its result as a new, reorganized memory store.